A C# developer is building a modding assistant for a strategy game. It uses Claude Sonnet 5.5 with adaptive thinking to inspect asset files, and players want to see what it is up to while it works.

Between tool calls, Claude Sonnet 5.5 writes notes to the user. The longer ones come back as progress-update `thinking` blocks whose text is empty by default. Three steps put a summary of each note on screen:

1. In the thinking settings, set `display` to `"updates"`. The field is `Display` in the C# and Go SDKs and `display_` in the Ruby SDK.
2. Send the beta header, since this display mode is a beta:

```text
anthropic-beta: thinking-display-updates-2026-08-18
```

3. Render every `thinking` block that has text.

These steps are for adaptive thinking only. With `thinking: {"type": "between_tools"}`, sending `display` returns a 400 error.